**Q: I log in to the AWS console as an IAM user. I figured creating an access key was my only choice for Claude Code on Bedrock. Is there something better?**

There is: sign in through your browser with your AWS Management Console credentials, which gives you temporary credentials for Claude Code to use with Amazon Bedrock. AWS recommends this method if you access your account as an IAM user, as the root user, or through federation with IAM. The `aws login` command for it requires AWS CLI 2.32.0 or later.

AWS also warns against using an IAM user's access keys when you develop purpose-built software or work with real data. People who access AWS through IAM Identity Center should use an SSO profile instead.